**When no mod's `tool.call` hook fires in Claude Code**

A Claude Code mod that logs tool calls may record nothing for a particular call, even if it is the first mod in the chain. One cause is that the call was blocked before any mod's `tool.call` hook ran. The hooks with that position are `PreToolUse` hooks configured in managed settings: Claude Code runs them ahead of the first mod's `tool.call` hook, and a block from one of them means every mod's `tool.call` hook is left out for that call.